**How much faster did operational reporting get at YMCA South Australia with Claude?**

Operational reports that previously took a full day to compile can be produced in less than 30 minutes, according to Anthropic's case study on YMCA South Australia. Those reports include cross-site benchmarking, trend analysis and recommended actions. The case study says the time recovered frees site managers to spend it on programs and community relationships. Comparing performance across sites had been a challenge before, because the organization's data was spread over multiple databases and thousands of records.